**Effort, tested with token counts**

Effort is the Claude API control for how much Claude thinks in an agent loop that uses adaptive thinking (`"type": "adaptive"`). Its effect can be checked by measurement. Run the agent's questions and record two totals for each turn, output tokens and thinking tokens, summed over the turn's requests. Then adjust effort, run the questions again and set the new totals beside the old ones. Thinking is counted within output, so both numbers are worth watching.